A platform engineer named Tomás listed three documentation hosts for his team, then watched Claude read a blog on a fourth host during a new Code session. No prompt appeared, and he suspected a bug.

Claude Desktop on third-party (3P) was behaving as designed. In Code sessions, each host in the egress allowlist, `allowedEgressHosts`, becomes an allow rule for Claude Code's `WebFetch` tool, unless the entry is for Web Fetch alone or separately deployed Claude Code managed settings take precedence. The key doesn't block a fetch to another host.

New Code sessions start in Auto mode by default. In Auto mode, and in bypass permissions mode, Claude Code doesn't ask the user before fetching from an unlisted host. To get a prompt, Tomás sets `WebFetch` to `"ask"` in `builtinToolPolicy`, which requires approval for every fetch and also applies in the Claude tab.